`Tab Context` is a footer that the Claude API appends to results of the browser use tool (`browser_toolset_20260801`). It is triggered by a result that carries both text and a `browser_state` block, the structured tab inventory your application sends. A blank line separates it from your text, and it gives Claude the new tab state with no separate `list_tabs` call. Its tab lines have no `(current)` marker:

```text
Tab Context:
- Executed on tab_id: tab-1
- Available tabs:
  • tab_id tab-1: "Documentation" (https://example.com/docs)
  • tab_id tab-2: "Pricing" (https://example.com/pricing)
```